# How to Prepare a Win-Back with the review-reputation Skill

A win-back is a message meant to bring a lapsed customer back. The review-reputation skill in Anthropic's Small Business plugin sets out these steps for Claude.

**1. Confirm what the owner can honor.** Before drafting anything, Claude asks what is available, and it must never invent a discount, credit, free service or priority slot. The skill's sample prompt reads:

```
Before I draft these — what's actually on the table for a win-back?

  Something like a discount or a free check-up
  A straight personal note with no offer
  A call from you rather than an email

For the four highest-value names I'd suggest the call. An email to someone
who spent USD 9,000 with you reads as a mailing list.
```

**2. Write one message per customer, tied to something real.** The message can mention what the person bought, what was fixed, or the season their equipment gets serviced. Generic "we miss you" mail is, in the skill's view, exactly what these customers already delete.

**3. Submit each draft for approval.** Every win-back is drafted for the owner to approve and is sent one at a time. The owner's approval covers both the message and the offer inside it. The stated reason is that an offer going out before the owner has agreed to honor it turns a churn problem into a refund problem.

**4. Stop after one attempt.** A second and third try with someone who has not replied damages the brand and, in the case of email, damages deliverability for everyone else. The skill's rule is one good message, after which the customer is left alone.